**In Claude Code, which prompt should I roll back to after a deny verdict? The last one?**

Not necessarily. Pick the prompt that first brought the denied content in. Inference hooks, which let a Claude Enterprise organization's AI security server allow or deny requests, send the whole conversation each time, so the content has to be removed at its origin. In Claude Code:

1. Run `/rewind`.
2. Select the prompt that first introduced the content.
3. If asked, choose **Restore conversation**.
4. Edit or clear the prompt that comes back into the input field.

If you'd rather begin from scratch than keep the earlier turns, `/clear` starts over.